Halfway through tracing a family tree, a genealogy site's Claude Fable 5 agent is asked by the customer, "Which ship did my great-grandmother arrive on?" The developer's workaround stops the agent, prints the answer, and restarts the overnight search.

A send-to-user tool removes that stop. This client-side tool delivers a message verbatim, and the agent's turn continues:

```json
{
  "name": "send_to_user",
  "description": "Display a message directly to the user. Use this for progress updates, partial results, or content the user must see exactly as written before the task finishes.",
  "input_schema": {
    "type": "object",
    "properties": {
      "message": {
        "type": "string",
        "description": "The content to display to the user."
      }
    },
    "required": ["message"]
  }
}
```

When the call arrives, the site renders the input in its UI and returns a simple acknowledgement as the tool result. Tool inputs are never summarized. Claude Fable 5 rarely calls the tool unless the system prompt tells it to, so the developer adds that instruction and excludes narration and reasoning from the tool.